**Agent version pinning in a Managed Agents deployment**

A Claude Managed Agents deployment, the bundle that starts sessions on a cron schedule, keeps the agent version it pinned at create time. Updating the agent writes a new version, and sessions started by hand use the latest one, but the deployment does not follow. A prompt edit alone therefore never reaches scheduled runs. Calling `deployments.update` with the bare agent ID, which means "latest version", re-pins the deployment.